**Q: Our network team restricts outbound traffic on staff laptops. To get the Microsoft 365 connector working in Claude Desktop, which Anthropic addresses do I ask them to open?**

None for the connector's Microsoft 365 calls. The Microsoft 365 connector, which administrators set up for Claude Desktop in Claude for Government, calls Microsoft directly from each member's device, and those calls need no outbound access to any Anthropic host. Each device needs outbound HTTPS access to two Microsoft hosts for your cloud: the Microsoft Entra sign-in host and the Microsoft Graph host. On Commercial and GCC tenants, for example, these are `login.microsoftonline.com` and `graph.microsoft.com`. OneDrive and SharePoint file downloads also need your tenant's SharePoint and OneDrive hosts, plus `*.svc.ms` for Office documents.